**C# SDK: `client.Beta.Messages.Thread(...)`**

`client.Beta.Messages.Thread` creates the message thread helper in the C# `Anthropic` SDK, release 13.2.0 or later. Message threads are a beta feature of the Claude Messages API that keeps a conversation on the server briefly, so later requests send only new messages. The method is an extension method defined in `Anthropic.Helpers.Beta`. It takes a `ThreadCreateParams` object, and the `Messages` property of that object is required, which is why it appears here as an empty list. The returned helper sends each turn with `Send`.

```csharp
var thread = client.Beta.Messages.Thread(new ThreadCreateParams { ..., Messages = [] });
await thread.Send(...);
```